**Slash Commands and Plain-Language Prompts in the PostHog Plugin for Claude Code**

The PostHog plugin for Claude Code accepts work in two forms. A slash command is typed with a leading `/` and names a workflow, and the plugin ships with 12 of them. A natural-language prompt describes the goal in ordinary words. The plugin's marketplace listing says that 27+ PostHog tools can be used through natural language, with Claude making the API calls, for insight queries, feature flag management, A/B experiments, error tracking and LLM cost analysis.

The table sets four of the commands beside a prompt that the listing suggests in the same area.

| Area | Slash command | Suggested prompt |
|---|---|---|
| Feature flag management | `/posthog:flags` | "Create a feature flag for 50% of users" |
| Analytics queries | `/posthog:insights` | "Query page views by country" |
| A/B testing | `/posthog:experiments` | "Create an experiment to test the new checkout flow" |
| Debugging | `/posthog:errors` | "What are my top errors this week?" |

Three further commands cover other parts of PostHog. Dashboard administration goes through `/posthog:dashboards`, user surveys through `/posthog:surveys`, and AI usage tracking through `/posthog:llm-analytics`.

The two counts measure different things: 27+ is the number of PostHog tools the plugin exposes, while 12 is the number of slash commands it includes. The seven commands named here are a subset of those 12.